**I figured I could undo a marketplace default by sending `null`. Also, ours already shows `not_available`, so writing that again is a no-op, right?**

The first assumption is wrong, and the second depends on history. In the Claude Enterprise Plugins API, `default_installation_preference` (a marketplace's default installation setting for its plugins) cannot go back to `null`. Once a marketplace has a default it keeps one, the same as in claude.ai.

Writing the value that is already set normally changes nothing. The exception is a marketplace whose default was never set. Such a marketplace reports `not_available` while holding no setting, so the first write counts as a change, even when you write `not_available`. If someone set `not_available` earlier, repeating it is a true no-op.